Something broke overnight. Rafael, the on-call data engineer, cannot tell whether his credentials have stopped working or whether jobs are failing for another reason, and he does not want to change anything while he looks.

The Databricks plugin for Claude includes the `/doctor` command, a read-only Databricks health check. Run on its own, it checks the CLI, the profiles, and auth validity, and it tests auth validity via one API call:

```
/doctor
```

That answers his question about credentials. To look further, he passes `full`, which also checks compute and recent job failures:

```
/doctor full
```

Because `/doctor` is read-only, it suits a first look at a problem. Compute and job failures are only included when `full` is passed.